**Decision guide: four ways to shape Claude's output**

The options below come from the evaluation answers in the Claude Cookbook guide "Retrieval augmented generation", dated July 2, 2024, and they describe Claude 3-era models on the Claude API at that time.

| Need | Technique |
|---|---|
| Expert depth in an analysis | Role in the system prompt |
| Examples and reasoning kept orderly | XML tags with other techniques |
| A reply that begins with fixed text | Pre-filling |
| JSON output | A single tool with `tool_choice` |

**If the analysis is shallow,** assign a role. Telling Claude in the system prompt that it is a CFO made financial analysis more insightful, detailed, structured and actionable than leaving the role out.

**If the prompt has several parts,** combine XML tags with other methods. Multishot prompting places sample cases in `<examples>` tags, and chain of thought separates reasoning in `<thinking>` tags from the result in `<answer>` tags. The combination was described as producing "super-structured, high-performance prompts".

**If you want to write the opening of the response yourself,** pre-fill it. The method depended on the API. In the Text Completions API, the opening text was included in the prompt. In the Messages API, the last input message was given the `assistant` role, and Claude's response continued from that content.

**If a program needs JSON,** use tool use, in which Claude is given a tool definition to call. Three conditions applied together: provide exactly one tool, set the `tool_choice` parameter to instruct the model explicitly to use that tool, and write the tool's name and description from the model's perspective.